Claude Tag's ticket matches and drafted replies in an escalations channel are meant to be checked by a support agent before anyone acts on them. Ahead of merging tickets or sending a reply, the agent should open the ticket that Claude matched to the escalation and read the draft Claude wrote. Claude can flag a likely duplicate and prepare the customer response, while the merge and the send are the agent's steps.